# Tenant-level Config in Claude for Government

Claude for Government has two administrative levels that matter for product settings: the tenant, and the organizations within that tenant. The admin portal has a Config page at each level. The tenant-level page is intended for tenant administrators, the people who set product settings and enforce them across every organization in their tenant.

Two of the page's jobs match those two verbs, setting and enforcing.

**Setting** is done with tenant-wide defaults. On the tenant-level Config page, a tenant administrator chooses defaults for product behavior, and their scope is the whole tenant instead of a single organization.

**Enforcing** is done with locks. A tenant administrator can lock a setting on the same page, and organizations in the tenant can't change a locked setting. A default states the tenant's choice of value, while a lock is the control that keeps organizations from altering it.

An administrator who has learned the Config page at one level already knows it at the other. In the Claude for Government admin portal, Config works the same way for a tenant as it does for an organization, and the list of settings is identical at both levels. A setting that appears on an organization's Config page therefore also appears on the tenant's page, which is where the tenant administrator would give it a tenant-wide default or lock it.